Ingrid, a security engineer at a game studio, is reviewing a teammate's draft trust policy for an IAM role that Claude will use from Slack. The draft has a single condition: the incoming token's audience must match. Her teammate assumed that value was unique to their company.

It isn't. For AWS roles in Claude Tag's federated agent access, the feature that lets Claude use an IAM role in Slack channels under the organization's agent identity, the identity token's audience is always the same:

```
sts.amazonaws.com
```

Every organization gets this same audience, so a check on the audience alone doesn't distinguish her studio from any other organization. Ingrid sends the draft back with one change: condition the trust policy on the token's `sub` claim, its subject, as well as on the audience.